**Who decides how the Office add-in reaches Claude**

Employees at two organizations can see an identical Claude interface in Office even though one organization calls Amazon Bedrock and the other routes requests through a gateway. The difference lies in a single selection that the IT admin makes at deployment time. In Claude for M365, that selection is called the connection path, and third-party deployments have four to pick from: Foundry direct, Vertex AI direct, Bedrock direct, and LLM gateway.